**Q: Fable 5 blocks, I get billed for it, my app retries on Opus 4.8. One charge or two?**

Two. When a classifier block on Claude Fable 5 is a billed one and your application then falls back to Claude Opus 4.8, both the blocked request and the fallback request are charged. There is a partial offset on the retry: the Opus 4.8 input tokens are priced as a cache read rather than as the cache write that a model switch normally triggers, which offsets the prompt-cache cost of retrying. Server-side fallback applies that pricing automatically. With client-side fallback, the lower rate needs a fallback credit token, which you redeem yourself or let the Anthropic SDK's refusal-fallback middleware redeem for you.